**Muting a user and reacting to audio status changes**

Muting someone with the Zoom Meeting SDK for Windows takes one call on the audio controller, `audioCtrl->MuteAudio(userId, true)`. Reacting to audio events takes a listener, attached with `audioCtrl->SetEvent(new MyAudioListener())`, whose `onUserAudioStatusChange` override receives an `IList<IUserAudioStatus*>*`. In this audio illustration of the controller pattern from the Zoom plugin's zoom-meeting-sdk-windows skill, the listener's base class is `IMeetingAudioCtrlEvent`.

```cpp
audioCtrl->SetEvent(new MyAudioListener());
audioCtrl->MuteAudio(userId, true);  // Use feature

// in class MyAudioListener : public IMeetingAudioCtrlEvent
void onUserAudioStatusChange(IList<IUserAudioStatus*>* lst) override {
    // React to audio events
}
```